**Do an added plugin's MCP servers connect?**

They do. When a TypeScript Agent SDK application loads extra plugin folders mid-session through the `addPlugins` option of `reloadPlugins()` (Agent SDK v0.3.301 or later, Claude Code v2.1.301 or later), the MCP servers belonging to each added plugin are connected along with it. To load a folder while leaving its MCP servers unconnected, set `skipMcpDiscovery` on the entry for that folder. The choice is made folder by folder, since the setting sits on the individual entry.